Uploading a file to Zoom IQ is handled by three APIs, named Upload IQ file, Upload iq multipart file, and Initiate and complete a multipart upload. A developer looking for the classic OAuth permission behind them finds it among the conversation scopes. In the Zoom plugin's `classic-scopes.md` reference, which is part of the anthropics/knowledge-work-plugins repository, each of the three upload APIs is listed under `iq_conversation:write` and again under `iq_conversation:write:admin`.